How well proposed portfolio changes would work, and what they would cost, are kept out of the three or four sentences that open a rebalance review. Where a draft rebalance plan exists, those sentences only note that it follows and name the sleeves it addresses. Any part the advisor passes on to a client is to go through /compliance beforehand. Both instructions apply to the Executive Summary written under the portfolio-rebalance-review skill of Anthropic's Claude for Financial Advisors plugin.